**I inherited a C# Claude agent with `throw new BetaToolError(...)` inside a tool. Won't that take down the whole run?**

No. The beta tool runner in Anthropic's C# SDK converts a `BetaToolError` thrown from a tool body into a `tool_result` with `is_error: true`, carrying the content that you passed in. Your predecessor was choosing the words Claude receives about the failure:

```csharp
catch (HttpRequestException ex)
{
    throw new BetaToolError($"Weather service unavailable: {ex.Message}");
}
```

The shaping happens inside the tool because the C# runner offers no hook for inspecting a tool result on its way to Claude. The same `catch` block is the place to log, as the C# SDK doesn't log failed tools.